# Troubleshooting: Claude Code will not sign in with a Team or Enterprise account

**Symptom:** Claude Code, the command line tool for Claude models, is installed, but it is not using your organization's Team or Enterprise plan.

**Expected flow.** Typing `claude` in the terminal starts a session, and setup or first use prompts for a login method. Picking "Claude account with subscription" leads to an OAuth prompt, where you select the Team or Enterprise plan and click "Authorize" to link the subscription.

**Case 1: You are signed in with a different account.** Run this command in Claude Code to choose another login method:

```
/login
```

Then continue with the expected flow above.

**Case 2: The option to authenticate with your preferred account is missing.** Update Claude Code, in this order:

1. End the active session completely with `/logout`.
2. Run `claude update`.
3. Restart the terminal completely. The change needs this restart to take effect.
4. Run `claude` and select the correct account.

**Also check the seat on an older Enterprise plan.** These plans have either Chat and Chat + Claude Code seats, or Standard and Premium seats. Claude Code is available only on Chat + Claude Code seats, which use usage-based billing, and on Premium seats, which use seat-based billing. A member on a Chat seat or a Standard seat of such a plan needs one of those two seat types before using Claude Code with the organization's account.